A support bot sends Claude two pictures at once: a customer's screen, where it must find a spot to click, and a large company logo for context. The developer wants strict sizing for the first and doesn't care about the second. She considered splitting them into separate calls.

One Messages API request is enough. The `oversized_image` setting inside an image block's `transformations` belongs to that image alone, and each block is checked against its own value. `"error"` rejects an image that would be shrunk. `"downsize"` keeps automatic resizing and is the default when the field is left out. She marks only the screenshot, shown first among these two content blocks:

```json
[
  {
    "type": "image",
    "source": { "type": "base64", "media_type": "image/png", "data": "..." },
    "transformations": { "oversized_image": "error" }
  },
  {
    "type": "image",
    "source": { "type": "base64", "media_type": "image/png", "data": "..." }
  }
]
```